**Decision guide: choosing a tool in the Zoho Desk plugin for Claude**

Claude's Zoho Desk plugin exposes its functions as MCP tools, each a named operation for customer support work in Zoho Desk. The questions below lead from a need to the tool whose name fits it.

**Does something have to be found first?** Three tools search, one for each kind of record. Tickets are searched with searchTickets, contacts with searchContacts and accounts with searchAccounts.

**Is the aim to retrieve an account or a contact?** Use getAccount for the first and getContact for the second.

**Is the ticket record itself the subject?** The choice depends on the action:

| Action on tickets | Tool |
|---|---|
| Create | createTicket |
| Read | getTickets or getTicket |
| Update | updateTicket |
| Delete | deleteTicket |

**Is the conversation on a ticket the subject?** Four tools serve replies and ticket conversations. Sending a reply calls for sendReply. Reading is covered by the other three: getThreads and getThread, a plural and singular pair, plus getTicketConversations.

**Does the work call for a new task?** The plugin creates tasks with createTask, the only tool in its marketplace listing with "Task" in the name.

One distinction is easy to miss. Changing a ticket and replying on it are separate tools in this plugin, updateTicket and sendReply, so a request to edit the ticket points to the former and a request to answer on it points to the latter.